**`Path contains null bytes` in older Claude Code versions**

`Path contains null bytes` is the error that Claude Code named before v2.1.281 when a Read, Write, Edit or NotebookEdit path held a null byte. In those versions the tool never ran and the whole turn ended. From v2.1.281, the tool call alone fails, Claude gets a message such as `Read file_path cannot contain null bytes (\0)` as the result, and the turn carries on.